**Q: What is Hebbia's Matrix, and where does Claude fit in?**

Matrix is the part of Hebbia's platform that lets users analyze hundreds of documents simultaneously. According to Hebbia's Claude customer case study, Claude helps in four ways when a user enters a query:

- It generates prompts for complex analysis.
- It provides metadata and quick summaries, a job handled by Claude Haiku.
- It offers detailed analysis of technical documents.
- It enables natural language interactions, so users don't need to write technical prompts.

Claude Haiku is the only model in that list tied by name to a specific task.